**Starting a first Claude Code session in a project**

To begin working interactively with Claude Code on a codebase, two steps follow the install. First, get a terminal open in the directory of the project to be worked on. Second, type the single word that launches the tool, `claude`, and run it. The interactive Claude Code session then appears right there in the terminal window. A developer with a web app in one folder, for example, opens the terminal in that folder before launching.